**We never touch message history on purpose, yet thinking still stops matching after the first turn. How?**

Look for accidental edits, called Tier 1 in the severity tiers for preserved thinking. On Claude API models such as Claude Mythos 5.1 and Claude Haiku 5.5, each `thinking` block's `signature` records the top-level `system` prompt as well as the earlier messages. A template that re-renders the prompt with a turn counter, a date or live state therefore changes the prefix on each request. The other Tier 1 cause is drift: content that passes through an SDK or your own domain model and comes back altered. The product needs neither change, so remove the edit. This is a one-time fix.